# How files refer to other resources in `ant apply`

`ant apply`, a command of the `ant` CLI (version 1.30.0 or later), creates and updates Claude API resources such as agents, skills and deployments from files in a repository. Where the API expects another resource's ID, a file can hold one of several forms of reference.

**Relative paths.** A path names another file in the project. For agents and skills, `ant apply` pins the reference to the version it has just applied. One run therefore updates both an edited skill and everything that references it. Paths also work inside objects: in a deployment's `resources` entry, sibling keys such as `access` are kept.

**Globs.** Under `skills`, a pattern such as `../skills/*` references each skill that it matches and passes over other matches, a README for example. A path or glob with no match at all is an error.

**IDs.** For a resource that the project's files don't manage, write its ID (`agent_...`, `skill_...`).

**GitHub URLs.** A skill can be referenced as `https://github.com/<owner>/<repo>/tree/<branch>/<dir>`, for instance a directory of Anthropic's open-source skills repository at `https://github.com/anthropics/skills`. The command downloads that directory and uploads it. The reference stays pinned to the resolved commit until a run with `--upgrade`. A private repository needs `GITHUB_TOKEN` set.

**Anything else** goes to the API as written.

This agent file combines a glob with a pass-through object:

```markdown
---
name: Code reviewer
model: claude-opus-5-6
skills:
  - ../skills/*
  - {type: anthropic, skill_id: xlsx}
---

You review pull requests for correctness, security, and readability.
```

The first entry resolves to the project's own skills, and the second reaches the API unchanged.